Inheriting a logistics startup's automation, a new CTO finds that six agents log in through one generic service account, with the password written into a script. She asks how urgent this is.

Phase 6 of the agent implementation workflow in Anthropic's Zero Trust for AI Agents guide, protecting agent credentials, gives a blunt answer. Static API keys, embedded credentials and shared service-account passwords are among the first things an attacker with model-assisted code analysis will find, and should be treated as already compromised. One stolen shared credential opens every system those agents can reach. The fix is a distinct identity for each agent, backed by cryptographic authentication and hardware-rooted wherever possible. That contains the blast radius, meaning the extent of damage, of credential theft while enabling granular access control and accurate audit trails.